**Q: I'm writing a parser for Glean's getdocuments response. I expect `documents` to be a list where each item wraps a document object. Is that the shape?**

No. In a Glean `/getdocuments` response, `documents` is an object keyed by the id or url you requested, and each value is the Document object directly, with no wrapper. The enterprise-search skill's API reference in anthropics/claude-tag-plugins shows a value like this:

```json
{"id": "...", "title": "...", "url": "...", "datasource": "...", "docType": "...",
 "content": {"fullTextList": ["...", "..."]}, "metadata": {...}}
```

When the document is missing or not visible to the caller, the value is an error entry instead, and its `error` is a plain string:

```json
{"error": "Document not found"}
```

Your parser should check each value for `error` before reading Document fields.